**Q: Can someone list everywhere I can make a Messages API call and have Claude think first? We haven't picked a cloud yet.**

Thinking, which lets Claude reason through a problem before it replies, is available through the Messages API on seven platforms, for all models:

1. Claude API
2. Claude Platform on AWS
3. Claude Models on Google Cloud (Anthropic managed)
4. Claude Models on Google Cloud (Google managed)
5. Amazon Bedrock
6. Amazon Bedrock (bedrock-runtime)
7. Microsoft Foundry

If the Messages API is all you need, thinking won't narrow your choice among these. The choice narrows if you also want thinking through Managed Agents, which is listed as available on the first three only. Defaults and accepted `thinking` values are set per model.